**How can I tell which Microsoft account hooked our Entra tenant up to Claude?**

Search your Claude Enterprise audit logs for `org_entra_tenant_linked`, the event recorded when a Microsoft Entra tenant is connected to the organization. Its `event_info` has three fields:

- `entra_tenant_id`: the ID of the Microsoft Entra tenant.
- `signer_oid_hash`: a hash that identifies the Microsoft account that signed in.
- `role_template_id`: the ID of that account's Microsoft Entra role.

The signing-in account is therefore represented by a hash in `signer_oid_hash`, alongside the ID of the Entra role it held. Audit logs exist only for Enterprise organizations, and an Owner or Primary Owner exports them.